**Is an agent caching as well as its peers?**

An agent serving 84.2% of its input from cache would have sat at the median of 303,003 organization-days of tool-using Claude API traffic with caching in use, over the two weeks to August 23, 2026. Reaching 91.7% meant the upper quartile. The best tenth started at 95.9% for coding agents and between 94.2% and 94.8% for support, research, data and other agents. The metric being compared is the prompt cache's cache-read share of all input tokens.